`DELETE /v1/skills/{skill_id}` in the Claude Skills API removes an Agent Skill together with all of its versions when sent without the `skills-2025-10-02` beta header. Under the beta, it returns a 400 error while any version exists. Deleting a Skill's only version goes the other way: the beta allows it and leaves a Skill with no versions, while the current API returns a 400 error. In Python:

```python
client.skills.delete(skill_id="skill_01AbCdEfGhIjKlMnOpQrStUv")
```